**Replace, clear or keep: per-session overrides on Amazon Bedrock**

Nothing is merged when a Claude Managed Agents session on Amazon Bedrock (beta) overrides an agent's lists: a provided array takes the place of the old one entirely. To remove a list, send `[]` or null; to keep it, leave the field out. The caps are 256 entries for `tools`, 20 skills folders for `skills` and 20 servers for `mcp_servers`. A replacement system prompt in `system` may run to 100,000 characters, with null removing the agent's prompt and omission keeping it. These rules govern the `agent_with_overrides` object.

```json
"agent": {
  "type": "agent_with_overrides",
  "id": "<agent ID>",
  "skills": null,
  "tools": []
}
```